**Q: I'm about to submit my plugin to the Claude directory. Can I find out beforehand where it'll work? It also has some code under `modules` in its hooks file.**

You can. When you submit a plugin to the directory, the portal shows which surfaces the plugin supports before you complete the submission. That check is useful because claude.ai chat, Cowork, and Claude Code each load a different subset of a plugin's components.

The code you describe is called a mod: code that a plugin names under `modules` in `hooks/hooks.json`. The directory lists a mod for Claude Code.